**`tool_runner(..., thread=False)` versus a new runner**

`tool_runner(..., thread=False)` in Python creates a beta tool runner with no message thread, the beta server-side conversation store that the runner otherwise uses by default on supported platforms and SDK releases. A thread fixes `system` and `tools`, so code that edits them mid-run either turns it off at creation or creates a new runner, and thus a new thread, for the change. History carried over may need its thinking blocks removed on models such as Claude Opus 5.6.

```
tool_runner(..., thread=False)        # Python
toolRunner({ ..., thread: false })    // TypeScript
```